Where a plugin's parts run is noted on its Claude marketplace listing. For one plugin aimed at Google Ads and Google Analytics work, two included components both run locally, on the computer of the person using them. One component is named Ads and the other Analytics, and together they ship as part of Flai Google, FlaiData's free, open-source plugin.